Maintaining a large codebase, a developer knows that many new bugs are old bugs a colleague already fixed in another folder. He asks whether an AI model has been seen to go looking the way he would. Anthropic's July 15, 2026 customer story on the vibe-coding platform Base44 records one instance. Claude Fable 5 got stuck on a change to the harness behind Base44's in-app agent. It reasoned that the same problem had probably been solved elsewhere in the codebase, went to investigate that part, and came back with the fix. Yoav Orlev, Base44's Head of Product, said: "This reasoning of 'this probably has been solved somewhere else, so I should go there to investigate' is something we haven't seen so often in other models."